Real-time transcript archival is one job that Inference hooks can do for a Claude Enterprise organization. The AI security server, the HTTPS service that Anthropic calls for governed requests, archives each transcript as it arrives and always returns the allow verdict:

```json
{"action": "allow"}
```

The pattern is a push-based alternative to polling the Compliance API.